**Why would the prompt timeout matter in Inference hooks when we only care about file uploads?**

Two mechanisms still talk to your AI security server in prompts. **Test connection** sends only a test prompt, and after the circuit breaker trips, its recovery checks also send only a prompt. Both rely on **Prompt verdict timeout (ms)**, which is why Inference hooks (Claude Enterprise) leave that field editable even with **Check prompts and tool calls** off.

A server built just for file checks (beta) therefore has to return a verdict for prompts as well. If it ignores the recovery prompt, the breaker doesn't recover and stays tripped until someone turns **Enforce verdicts** back on.